A reusable support-bot template is almost ready to publish, and its developer wants the README to say which data-handling options remain open to people who deploy it on Claude Platform on AWS.

Three statements belong there. First, Claude Platform on AWS follows the same data retention policy as the first-party Claude API. Second, zero data retention (ZDR) is available on request through the Anthropic account representative. ZDR prevents prompts and responses from being stored at rest after the response is returned, except where needed to comply with law or combat misuse. Third, HIPAA readiness is available, subject to the requirements documented for HIPAA readiness on Claude Platform on AWS. Under HIPAA readiness, data can be retained with safeguards that protect PHI (protected health information). The README should also mention that the two arrangements cover different feature sets.